Cox Communications scaled its use of Claude Code to about 2,500 users, according to a Claude customer case study dated June 29, 2026. More than half of those users worked outside engineering. Cox is the largest private broadband provider in the United States by the same case study's account, with 15,000 employees in total.